A freelance programmer, Idris, has a copy of Anthropic's Rust library on his workstation and all the required tools installed. He is unsure which commands take him from a fresh checkout to compiled code.

For the Anthropic SDK for Rust, the library in anthropics/anthropic-sdk-rust that gives Rust applications access to the Claude API, the development setup is two commands in a fixed order:

```sh
./scripts/bootstrap
cargo build
```

Idris runs the repository's own `./scripts/bootstrap` script first and follows it with `cargo build`. These commands come after the prerequisites in the contributing guide: Rust 1.94.1 or later, a C compiler, and on Linux pkg-config and the OpenSSL headers. Testing is a separate step, done with `./scripts/test`.